**Making sure Claude Sonnet 5.5 acts on what a user types during a task**

Of the places a harness might put a user's mid-task words, the inside of a `tool_result` block is the one Claude Sonnet 5.5 mistakes for injected instructions most often, so it is never to be used. The model may otherwise ignore the words or ask the user to confirm them. The correct spot is in the same user message as the tool results but in a separate text block, positioned after the final `tool_result`. Delivered this way, the mid-turn input reaches the model as a user turn.